**Replaying saved conversations without losing reasoning**

A team with several Claude Platform accounts might save a conversation generated under one account and resend it later under an unrelated one. If the conversation came from Claude Fable 5.2 (`claude-fable-5-2`), that replay goes ahead without the stored reasoning, because the API removes it. To avoid the loss, send the replay from the originating account or from a linked account. The content subject to this rule is the conversation's Claude Fable 5.2 thinking blocks.